**Preventing product drift across 12 seconds of video**

Over 12 seconds of motion, a product in a generated UGC (user-generated content style) ad can drift or pick up hallucinated details. The QuickDesign skill tells Claude to counter this by sending more than the composited still. The raw product photos travel alongside it as `@Image2` and `@Image3`, acting as pixel anchors for the item. The composited still itself, a nano-banana-2 edit of subject plus product, takes the `@Image1` slot as the anchor for action, pose and setting. All of these references go to Seedance 2.0 R2V, the reference-to-video model.